**A cloud session is missing when you type `@` in Claude Code**

If you want Claude to message a cloud or Remote Control session and its name does not appear after typing `@`, ask Claude to list your sessions beyond this machine. Such sessions are offered only once Claude has listed or messaged them; until then you see just your other live local sessions. This is how the `@` session typeahead for cross-session messaging behaves, and session mentions require Claude Code v2.1.232 or later.